# Troubleshooting: a service account's role update fails

This entry covers `POST /v1/organizations/workspaces/{workspace_id}/service_accounts/{service_account_id}`, the Update Service Account Workspace Member endpoint in the Claude API's beta organization API.

**You authenticated with an Admin API key.** This endpoint does not take Admin API keys. Use an OAuth access token carrying the `org:admin` scope instead. Such a token comes from `ant auth login --scope org:admin` or from a workload identity federation rule.

**The response is HTTP 400.** Check whether the workspace is archived. A role update aimed at an archived workspace returns 400.

**The service account has been archived.** An archived service account cannot be updated, and the endpoint rejects the request. The workspace being active does not change this, so look at the state of both the workspace and the service account.

**The target is the default workspace and the account was never added explicitly.** A service account's membership in the default workspace can be implicit, and the update endpoint changes explicit memberships only. To give that membership a role, add the service account explicitly with `POST /workspaces/{workspace_id}/service_accounts`.

**The response is HTTP 403.** Open the response body and read `error.details.error_code`. The error code specific to this endpoint is `sandbox_egress_restricted`, which arrives with status 403.

**Some other failure appears.** Like any Claude API method, this one can also return the general HTTP errors, so a status that matches none of the cases above may be one of those.